Identifying and fixing vulnerabilities proactively, while code is being generated and reviewed, is the purpose that the Snyk Security plugin's listing gives for bringing Snyk into AI-assisted development. To serve that purpose, an AI assistant gains the ability to scan code, dependencies, infrastructure and containers for security problems. The listing in the Claude marketplace credits this ability to Snyk MCP.